**MCP Inspector CLI in a script exits with `auth_required` on step-up. Is that a decline?**

No, the two outcomes are distinct. Step-up authorization happens when a request needs scopes the current token lacks, and the MCP Inspector CLI then prompts on stderr:

```
Proceed with step-up authorization? [y/N]
```

- `y` continues.
- `N`, or EOF with no answer, declines.
- A non-TTY stdin that sends nothing within 5 seconds fails with `auth_required`.

The third case fits a script whose stdin stays open but silent. To approve from a script, pipe the answer in with `echo y | ...` ahead of your Inspector command. Piped input is accepted as long as it is newline-terminated or stdin closes. Enterprise-managed step-up skips the prompt and re-mints silently.